A developer maintaining a fitness-coaching bot checks an agent's revision history by hand. He lists the agents, copies the top ID with the mouse, and pastes it into a second command. He would like a script to do both steps.

The `ant` CLI supports chaining: capture the first result of a list command in a shell variable, then pass it on. For Claude Managed Agents:

```bash
FIRST_AGENT=$(ant beta:agents list --transform id --raw-output | head -1)

ant beta:agents:versions list --agent-id "$FIRST_AGENT" --format jsonl
```

In the first line, `--transform id --raw-output` makes the list command emit one bare, unquoted ID per line, and `head -1` takes the first. The second command receives that value through `--agent-id` and lists the versions of that agent, with `--format jsonl` setting the output format.